# Tapping and swiping in an app from Claude Code Desktop

To try an iOS app by hand from Claude Code Desktop, click and drag on the simulated iPhone or iPad screen, which produces taps and swipes. This works between tasks and also while Claude is working, although input should wait whenever a **Claude is using this device** badge appears, because both of you drive the same device. The surface that takes these gestures is the iOS Simulator pane, a public beta feature on macOS that serves as a control surface and not only a viewer.